A cURL command written for Anthropic's hosted Managed Agents service names `https://api.anthropic.com` in its URL. To use such a command against a self-hosted Claude Managed Agents server, for instance to create the agent that a session will run, edit that part of the URL first. The server offers the same API as the hosted service, and the text that goes in place of the hosted address is `$ANTHROPIC_BASE_URL`, the variable set to your server's address.